To keep an aquarium shop's Java code tidy, its developer is wrapping uploads of fish-care sheets in one helper method. Writing the signature raises two questions: which type goes into Claude's upload call, and which type comes out?

In the Java SDK, the Claude Files API upload is `client.files().upload(...)`. It takes a `com.anthropic.models.files.FileUploadParams`, assembled with a builder, and returns a `com.anthropic.models.files.FileMetadata`, which describes the stored file.

```java
import com.anthropic.models.files.FileMetadata;
import com.anthropic.models.files.FileUploadParams;
import java.nio.file.Paths;

FileUploadParams params = FileUploadParams.builder()
    .file(Paths.get("/path/to/care-sheet.pdf"))
    .build();

FileMetadata meta = client.files().upload(params);
System.out.println(meta.id() + " " + meta.expiresAt());
```

`FileMetadata` exposes `id()`, the identifier that messages use to reference the file, and `expiresAt()`, an `Optional` that is empty when the file has no expiry. The call shown sends no beta header, which works from SDK 2.56.0 onward because the Files API is out of beta.